Batched requests with a JSON output schema get API-side retries when they meet a schema compilation error in Claude structured outputs. The errors concerned occur before Claude runs: a 429 `rate_limit_error` with the code `schema_compilation_rate_limit_exceeded`, and a 529 `overloaded_error` sent while the API is busy compiling schemas. The API keeps retrying the affected request until the batch expires. Some rules differ on Claude 5.5 and earlier models.